`client.beta.agents.update` changes a Claude Managed Agents agent from the Ruby SDK's beta namespace. The agent ID is the positional first argument, followed by the agent's version in `version:` and the new value, here a system prompt in `system_:` (trailing underscore included). Reading `version` on the returned object gives the new version.

```ruby
updated_agent = client.beta.agents.update(
  agent.id,
  version: agent.version,
  system_: "You are a helpful coding agent. Always write tests."
)
puts "New version: #{updated_agent.version}"
```